**The `bundle_domain` object returned by Claude Tag Create Bundle Domain**

`bundle_domain` is the `type` of the object that the beta Claude API endpoint Create Bundle Domain returns with HTTP 200. The object represents a network rule of a Claude Tag Bundle and has eight fields: `id`, `action`, `bundle_id`, `created_at`, `match`, `read_only`, `type` and `updated_at`. `action` says whether requests are allowed or blocked, `match` describes the requests covered, and `read_only` is true when this API cannot update or delete the rule.